An agent can reach a right answer with a tool that lacks the functions it wants by substituting plain arithmetic. In one recorded run, the constant 0.7071 stood in for both sin(45°) and cos(45°), `**(1/2)` replaced the missing `sqrt`, and rounding to 2 decimal places was done manually. The result, `87.25`, matched the expected answer; it took 31.06s and 12 calls to the `calculator` tool. This was the projectile task in the Claude Cookbook "Tool evaluation" sample report, from the Python notebook dated September 10, 2025, whose code uses `claude-sonnet-4-6`.